**Q: How do I install the Prior Authorization Review Skill? I'm assuming it's been clinically validated since it comes from Anthropic.**

It has not been validated for clinical use. The Prior Authorization Review Skill ships inside the Claude for Healthcare plugin, which Anthropic labels experimental and provides as-is for evaluation against test/sandbox systems. The plugin is not a medical device, and it should not drive patient-care or coverage decisions without qualified human review.

To get the skill, add the marketplace first and then install the plugin:

```
/plugin marketplace add anthropics/healthcare
/plugin install healthcare@healthcare
```

The skill lives at `skills/prior-auth` within that plugin, alongside the plugin's other healthcare skills, which load only when relevant.